**What is `Anthropic::FilePart` actually for? I see it in every Ruby upload example and nobody explains it.**

`Anthropic::FilePart` is the Anthropic Ruby SDK's wrapper for whatever you pass in the `file:` argument of `client.files.upload`, the call that sends a file to the Claude Files API. It holds one of two things: a `Pathname` pointing at a file on disk, or content that your program already has in memory.

```ruby
require "pathname"

# A file on disk
Anthropic::FilePart.new(Pathname("report.pdf"), content_type: "application/pdf")

# Content in memory
Anthropic::FilePart.new(content, filename: "notes.txt", content_type: "text/plain")
```

Watch the first form: the path has to be a `Pathname`, because a plain `String` is uploaded as the file's contents and is not opened as a path. Using `client.files` without a beta header needs SDK 1.64.0 or later.